**Q: Can I only cap Claude Enterprise spend for the whole company, or is it finer than that? And do alerts go just to admins?**

It is finer on both counts. Claude Enterprise supports spend limits at three levels: org, group and member. Threshold alerts are available for admins and for members, so they are not limited to admins. Beyond limits and alerts, Claude Enterprise also has model defaults and model access settings. Anthropic covers all of these under the "Control" topic of its webinar "Controlling Cost and Maximizing Value: Guidance for Enterprise Admins," which names the model doing the work as one of the two things that drive the bill, the other being tokens used.